**Deleting a Claude batch that is still running**

*I submitted a batch with the wrong prompt template and it's mid-run. I can just fire a DELETE at it to stop it and wipe it, yes?*

Not as a single step. In the Message Batches API, an in-progress batch has to be canceled before it can be deleted. Do it in this order:

1. Cancel the batch.
2. Delete it with the endpoint below.

```
DELETE /v1/messages/batches/{batch_id}
```

Cancellation might not take effect immediately, so check the batch's status between the two steps. A submitted batch can't be modified either, which means the fix for your template is to submit a new batch containing the corrected requests.